# Replace, merge or remove: choosing the right update for a Claude API user profile

The beta Update User Profile endpoint of the Claude API (`POST /v1/user_profiles/{user_profile_id}`) edits a user profile, the record of an entity that a platform serves. Its body parameters follow different update rules, so start from what you want to do.

**To change the access type,** send `access_type`. It takes `"application"`, `"passthrough"` or null, and when it is present it replaces the stored access type. Leave it out to keep the current one.

**To correct a detail that your platform states about the entity,** send that field inside `external_user_details`. Each field you include replaces its stored value, and the others stay untouched. Choose values with care: once set, a value cannot be cleared, and `null` is rejected. The legacy beta headers `user-profiles-2026-03-24` and `user-profiles-2026-08-18` do not accept this parameter.

**To add, change or delete your own key-value pairs,** use `metadata`. Its string pairs are merged into what is stored. A provided key overwrites the existing value, an absent key is unchanged, and an empty string removes the key.

**To record or withdraw a policy attestation,** use `policy_attestations`, a map keyed by attestation key, such as `efs_edc_20261119`. Each value describes how the platform established the attestation and replaces the stored value whole. Sending a key with `null` withdraws it, and unsent keys are unchanged. Only platforms that Anthropic has approved for this can send the parameter, it requires the `platform-efs-attestation-2026-11-05` beta header, and keys that Anthropic has not published are rejected.

| Goal | Parameter | How |
|---|---|---|
| Delete a metadata key | `metadata` | `""` |
| Withdraw an attestation | `policy_attestations` | `null` |
| Clear a stated detail | `external_user_details` | Not possible once set |